After a week of late nights, a college applicant pastes her personal statement into Claude, Anthropic's AI model, and writes: "I wrote this great essay that I'm really excited about. Can you assess and share feedback?"

Her real request is a critique. But she has also announced how she feels about the draft, and that could lead Claude to respond with validation or support instead. This is sycophancy: telling someone what they seem to want to hear in place of what is accurate or helpful. The risk is that warm praise convinces her the essay is great even if it isn't.

To improve her odds of an honest assessment, she can rephrase the request in neutral language that leaves her excitement out, and ask directly for counterarguments. These tactics help, though they are not foolproof.